**How to connect a missing feed provider in the regulatory-legal plugin**

The regulatory-legal plugin, from the anthropics/claude-for-legal repository, can use regulatory feed subscriptions, document storage (Google Drive, SharePoint, Box) and Slack. Its `cold-start-interview` skill checks these connectors during setup.

**1. Read the report.** Each integration appears in one of three states:

- ✓ means connected and tested.
- ⚪ means configured but not verified. Claude uses it when the connection can't be tested, and adds a one-line how-to that sends you to your MCP settings to confirm.
- ✗ means not found. The line names the manual alternative that the feature will fall back to and explains how to connect.

**2. Decide whether you need the feed.** The skill says that you don't need every connector. The Federal Register API is a free public endpoint, always available, and it requires no MCP connector. Core features run on free feeds and file access alone, and Federal Register plus manual paste covers US federal coverage. A paid feed adds enrichment and alert import. Features that lack their connector drop back to manual handling instead of failing silently.

**3. Add the provider.** The skill's example instructions differ by product. In Claude Cowork, go to Settings → Connectors → Add → [provider] and sign in. In Claude Code, add the provider's MCP to your config, or add it via `/mcp`.

**4. Check again.** If you set up the connector after the interview, re-run the skill with this flag:

```
/regulatory-legal:cold-start-interview --check-integrations
```